**Q: I've done multistate surveys for years. Can I ask the CoCounsel Legal plugin for Claude to compare all fifty states on an issue in one go?**

A fifty-state comparison is beyond what it is meant for. One research run with the CoCounsel Legal plugin, which brings Westlaw Deep Research into Claude, can cover up to three U.S. jurisdictions. The plugin's README in Anthropic's claude-for-legal repository also lists "Comparisons across more than three jurisdictions" as a case in which not to use it. A question comparing California and Texas law fits within the limit, and so does one that adds a third state. A fourth jurisdiction takes the comparison past what the plugin is intended to handle.